**Troubleshooting briefing: HTTP and WebSocket MCP servers in Claude Code plugins**

HTTP and WebSocket servers for the Model Context Protocol (MCP) have separate troubleshooting advice in the plugin-dev toolkit's server types reference (anthropics/claude-plugins-official).

*HTTP status codes.* A 401 calls for checking the authentication headers, which is where HTTP servers carry their credentials. A 403 calls for verifying permissions. After a 429, implement rate limiting, and after a 500, check the server logs.

*HTTP timeouts.* Increase the timeout if needed, check how the server is performing, and optimize the tool implementations. Reconnection is marked as not applicable to HTTP.

*Dropped WebSocket connections.* A WebSocket connection starts with a handshake (an upgrade request), becomes a persistent bidirectional channel, carries JSON-RPC messages, exchanges heartbeat keep-alive messages, and reconnects automatically on disconnect. When connections drop, the advice is to implement reconnection logic, check network stability, confirm that the server supports WebSocket, and review firewall settings.

*WebSocket message delivery.* Implement message acknowledgment, handle messages that arrive out of order, and buffer messages during a disconnection.

*The other two types, for context.* SSE (server-sent events) also reconnects automatically and authenticates through OAuth or headers. A stdio (standard input/output) server recovers by process respawn and authenticates through environment variables. WebSocket, like HTTP, authenticates through headers.